**Q: I've inherited a React Native project pinned to an old release of Zoom's meeting wrapper. Is there a version cutoff I should know about for the native SDK setup?**

The cutoff is `6.4.5`. The React Native setup guide in the partner-built Zoom plugin's Meeting SDK skill, published in the GitHub repository anthropics/knowledge-work-plugins, reports a note from the docs: for versions of `@zoom/meetingsdk-react-native` older than `6.4.5`, manual placement of the native Meeting SDK may be required. The wording is "may be required", so it is a possibility to check for in your project. Look at which wrapper version you have pinned, and also follow the guide's general advice to keep the wrapper and the native Meeting SDK versions aligned.